Ravi's Claude Code container works well for a while, and then its shell commands begin failing. He had capped the number of processes after a runaway script slowed the whole host, and his workaround is restarting the container whenever the failures appear.

A likely suspect is zombie processes, which can exhaust the process limit and cause the agent's shell commands to fail. Docker's `--init` option reaps them. It belongs with the resource limits of a hardened container for Claude Code or a Claude Agent SDK application:

```bash
docker run \
  --memory 2g \
  --pids-limit 600 \
  --init \
  agent-image
```

`--memory 2g` limits memory usage to prevent resource exhaustion. `--pids-limit 600` limits processes and threads to prevent fork bombs. Ravi keeps his process cap and adds `--init` so that zombies don't use it up.